**Every turn re-sends the context window**

The context window, which holds everything in Claude's current conversation, is sent again in full on every turn. A new message doesn't travel alone: whatever has accumulated in the window goes with it. This is one place where a conversation can use more tokens than expected, so it is worth being intentional about when to start a new session with Claude.